**Swapping certificates without presenting an unknown one**

While replicas of a Claude apps gateway restart one by one, some hold the old OIDC client certificate and some the new. Token requests stay valid as long as the identity provider has both, so register the new certificate first and keep the old one in place. Next replace the key and certificate files and restart, because the gateway loads them only at boot. Delete the old certificate from the provider last, once all replicas have restarted. This is the rotation order for certificate client authentication (`private_key_jwt`, Claude Code v2.1.284 or later).